A platform architect named Yuki keeps a backend service and its client library in two separate GitHub projects. She is changing an API field and hopes that one request to Claude, made in the backend's pull request, can commit matching updates to both.

Claude Code Action, the GitHub action that runs Claude on pull requests and issues, cannot work across multiple repositories. Claude's GitHub app token is sandboxed to the current repository only, so it cannot push to any other repository. The client library's commit therefore cannot come from the backend run.

Reading is treated differently from pushing. Claude can read public repositories, but only if the action is configured with tools to do so. If Yuki's client library is public and she sets up such tools, Claude can look at its code while changing the backend, though it still cannot push there.